**A 1 MB stored archive that expands to 60 MB**

If Anthropic stores a 1 MB archive for a plugin version and the files unpack to 60 MB in total, the ratio is 60, above the threshold of 50 (a figure that Anthropic can change). With content scanning on, the Plugins API for Claude Enterprise returns `400` for that upload. A log or data file is frequently responsible, and deleting or trimming it is the fix. The response `message` names the problem: the files are too repetitive.